Years ago, Helen uploaded her work history to a ZipRecruiter profile. Her nephew Sam, who is looking for his first job as a delivery driver, has nothing saved on his. Both want to apply for jobs from a chat with Claude, and both ask whether they must type out their details from scratch.

The ZipRecruiter plugin for Claude gives them two routes. Claude can use the resume and contact info already on a user's ZipRecruiter profile, which suits Helen. A user can also add the resume and contact info in the conversation, which suits Sam. In both cases Claude walks the applicant through any screening questions that come with the job. Both need to be signed in to a ZipRecruiter account to apply, and jobs hosted on a company's website are finished on that site.